**Decision guide: what a client does with each grader verdict in Claude Managed Agents**

A Managed Agents (beta) outcome is a task plus a rubric, defined with a `user.define_outcome` event and scored by a separate grader. The `span.outcome_evaluation_end` event carries a `result`, and that field has five possible values. Only one of them sends the agent into another graded round.

| `result` | What the platform does | A sensible client response |
|---|---|---|
| `needs_revision` | The agent begins another iteration. | Keep listening. |
| `satisfied` | The outcome is terminal and the session becomes `idle`. | Collect the deliverable. |
| `max_iterations_reached` | Grading stops. The agent may make one last revision before the session becomes `idle`. | Wait for `idle` before collecting anything. |
| `failed` | The session becomes `idle`. The rubric fundamentally doesn't match the task. | Repair the rubric or the description. |
| `interrupted` | A `user.interrupt` arrived during an active outcome. | Decide whether to send a new outcome or a message. |

The less common values need extra care. After `max_iterations_reached`, any final revision goes ungraded, because no further grader cycle runs. The last verdict may therefore describe an earlier state of the artifact.

`failed` points at the inputs. A description and a rubric that contradict each other are the standard example, and raising `max_iterations` leaves that contradiction in place.

For `interrupted`, timing is broader than the event name suggests: the event is emitted even when the grader had not yet begun evaluating. There is one exception. If the session is paused at its session budget, the interrupt is accepted and ignored, so a client waiting for `interrupted` in that state will not receive it.